HTTP 409 from `POST /v1/organizations/ip_allowlist` in the Claude Admin API (beta) depends on two conditions holding together: the `ip_ranges_version` in the request no longer matches the stored list, and the request would change that list. Nothing is saved in that case. Recovery has three steps. The caller reads the list again, applies the intended change to the fresh list, and sends the result with the version from the new read.